Teams that reach Claude Managed Agents (beta) by way of a cloud platform have a different secret to guard on their self-hosted worker. There, the worker signs in using that platform's credentials, and tool calls should execute somewhere with no access to them or to the cloud metadata server. These platform credentials stand in for the environment service key, known as `ANTHROPIC_ENVIRONMENT_KEY`, whose role is to authorize polling the environment's work queue and returning results to sessions.